**The `model` value in Claude Code skills and commands**

A skill or command in Claude Code can carry a `model` value. When that value applies and names a model other than the session's current one, the turn counts as a model switch. Each model has its own prompt cache, so the next request reads the whole conversation history with no cache hits. The change is temporary: your next prompt goes back to the session model. With `context: fork`, the `model` value is handed to a subagent instead, and that subagent has its own cache.